The `max_retries` setting has a default of 2 in the Anthropic Python SDK, and it can be changed in two places. Setting it on the client changes the retry count for that client's Claude API requests. Passing it to `with_options()` changes the count for a single call only. A value of 0 switches automatic retries off completely.

```python
import anthropic

client = anthropic.Anthropic(max_retries=0)  # no automatic retries

client.with_options(max_retries=5).messages.create(
    model="claude-opus-5-6",
    max_tokens=1024,
    messages=[{"role": "user", "content": "Hello"}],
)
```